When Claude Fable 5, late in a very long session, proposes a fresh session, cuts back its work or volunteers a summary for handoff, check what the surrounding harness displays to it. A visible remaining-token countdown is what most often sets this off, so the first remedy is to keep such counts out of the model's view if the design allows. The occasional behavior is called context-budget concern.